# Code review: a monitoring handler for Claude Managed Agents on Amazon Bedrock

This Python function handles parsed events from the beta endpoint `GET /anthropic/v1/sessions/{session_id}/events/stream`. The `monitor` object is the application's own.

```python
def handle(event, monitor):
    kind = event["type"]
    if kind == "span.model_request_start":
        monitor.request_started(event["id"], event["processed_at"])
    elif kind == "span.model_request_end":
        monitor.request_finished()
    elif kind == "span.outcome_evaluation_end":
        monitor.mark_job_done()
    elif kind == "session.deleted":
        monitor.reconnect()
```

**Model request spans: approved.** `span.model_request_start` fires when the agent initiates a model request and provides `type`, `id` and `processed_at` as a date-time. `span.model_request_end` fires when a request completes.

**Outcome branch: remove it.** Amazon Bedrock does not support outcomes, and a request that sends `user.define_outcome` fails with a 400 error. The branch also misreads the event. `span.outcome_evaluation_end` closes one evaluation cycle and carries a verdict with aggregate token usage. A `needs_revision` verdict means another cycle follows. Only `satisfied`, `max_iterations_reached`, `failed` and `interrupted` are terminal. The other events of this family are `span.outcome_evaluation_start`, which marks the beginning of a cycle, and a periodic heartbeat that tells a running evaluation from a stuck one.

**Deletion: do not reconnect.** `session.deleted` ends any active stream, and the session emits no more events. Record `processed_at` as the deletion time and stop listening.

**Missing: usage.** The monitor is meant to show spending, yet it ignores `BetaManagedAgentsSessionUsageEvent`. That event is a periodic snapshot of cumulative usage and tracked list cost for the session. Since the values are cumulative, display the latest snapshot and do not add snapshots together.